**Enterprise Admin Console: connections that the keys don't remove**

The Enterprise Admin Console delivers configuration to Claude Desktop on third-party (3P), and an app that uses it keeps connecting to Anthropic even with every connection-disabling key set. The app downloads its configuration from `api.anthropic.com` at every launch and at each configuration check, which runs every 10 minutes by default. It contacts `claude.ai` when the user signs in, alongside other sign-in hosts. In Claude Desktop 20.10192.0 or later, it requests the model catalog, which labels the model picker, from `downloads.claude.ai`.